A `tools` array entry with the type `code_execution_20260120` turns on the code execution tool in the Claude API. The entry carries a type and a name and nothing more, since this tool takes no input schema:

```json
{
  "type": "code_execution_20260120",
  "name": "code_execution"
}
```

Code execution is a server-side tool, meaning that it runs on Anthropic's infrastructure instead of in the developer's application. Once the definition is in the request, Claude runs code in a secure, sandboxed container, and the client executes nothing.